**We use Claude Code through Bedrock. I believe we're still on the old MCP client by default, and only other installs moved. Right?**

That stopped being true with Claude Code 2.1.274. The release switched Bedrock, Vertex, Foundry and telemetry-disabled installs to the v2 MCP (Model Context Protocol) client and to MCP 2026-07-28 negotiation with direct HTTP servers by default. Other installs already worked this way, so the change brought these four in line. You can opt out with either of these settings:

```
MCP_SDK_GENERATION=v1
MCP_PROTOCOL_NEGOTIATION=legacy
```

If your Bedrock install runs 2.1.274 or later and has neither variable set, it uses the v2 client and the newer negotiation.